CMEK (customer-managed encryption keys) makes data retention permanent for the Claude Platform workspace that receives the key. Once the key is attached, you can't turn data retention off in that workspace. The route back to a non-retaining setup goes through a different workspace: create a new one that doesn't retain data, then move your traffic from the keyed workspace to it.